Test case schema and data intake is an entry in the week-one request list of Anthropic's article "Don't let infrastructure slow down your agent build." The request has two parts: an agreed schema for test inputs and expected answers, and 5 test cases written by experts. Ownership usually sits with the business sponsor, the experts, data governance and system owners. Expert availability and data access sign-off are what can slow it down.